Hana runs a small pottery studio and keeps her glaze recipes and kiln instructions in loose text notes. At Anthropic's Agent SDK workshop she wants her agent to draw on those notes, but she has no idea how to package them.

The `knowledge` tool category in the workshop's freeform breakout fits reference material like hers. It reads `knowledge_base.json`, `documents.json`, or both, placed in `02-breakouts/freeform/data`. Each file is a JSON array of objects with four fields: `id`, `title`, `body`, and `tags`, which is an array of strings.

```json
[{"id": "...", "title": "...", "body": "...", "tags": ["..."]}]
```

Hana turns every note into one object. The recipe's name goes in `title`, its text goes in `body`, and words such as "glaze" or "kiln" go in `tags`. She saves the array as `knowledge_base.json` and enables the `knowledge` category.